**The next message after a session token expires**

A session's next message is what queues new work after a token expiry in Claude Managed Agents self-hosted sandboxes on Kubernetes. The sequence has three steps. First the session token, which has a limited life, expires while a sandbox is still running the session. The server then drops that sandbox. When another message arrives for the same session, new work is queued for it.